# What Claude can see during a watch, by code host

In Claude Code, a *watch* is the ongoing work that Claude does on a pull request after `/ship` finishes its review, or as soon as you type `/steward`. How much a watch can respond to depends on the code host.

**Comments.** Claude always works on your own comments. Each host then has its own rule for whose other comments count. GitHub admits people with write access, along with Claude's bot on github.com. GitLab admits anyone with the Developer role or higher. Bitbucket admits default reviewers and, on Data Center, people who can push. Azure DevOps admits the people whom a branch policy names individually as required reviewers.

**Failed checks.** On GitHub, Claude reads GitHub Actions logs and re-runs the jobs that failed. On the other hosts, the only logs it reads are those from GitLab CI/CD, Bitbucket Pipelines, and Azure Pipelines, and it can re-run some GitLab jobs and some Azure builds.

**Forks.** A pull request from a fork narrows the watch. On GitLab, Bitbucket, and Azure DevOps, Claude sees neither its checks nor its comments, and you have to name the base, as in `/ship upstream/main`. On GitHub, you add a remote for the parent repository. If you can't push to that parent, the watch lasts only until another person comments or reviews.

**Hosts with the smallest view.** Azure DevOps Server, Gitea, and GitLab under a subpath require you to open the pull request yourself. A watch on these can resolve merge conflicts and push, but checks and comments are invisible to it.